An Owner tries to revoke a setup token on an archived MCP tunnel in Claude Enterprise, and the revoke fails. Archiving doesn't revoke tokens, so the failure matters. The Owner tells the engineer who runs the stack, and the failure goes into the incident report along with any other revoke that didn't succeed. The report about the compromised tunnel goes to your Anthropic account team.